**The Remote.com Plugin for Claude Code**

Remote.com is one of the plugins listed in the Claude marketplace on claude.com. According to its listing, it opens up Remote's HR, payroll, contractor, time-off and expense tools directly from Claude Code, and it does so through the Remote MCP server (MCP stands for Model Context Protocol).

Eight skills come with the plugin. Five have names that begin with `remote-api-`: `remote-api-auth`, `remote-api-forms`, `remote-api-integration`, `remote-api-onboarding` and `remote-api-webhooks`. The remaining three are `remote-payroll-and-payslips`, `remote-reporting` and `remote-time-off-workflow`. Seven of the eight carry a description in the listing that says what the skill does and when to use it, while `remote-api-onboarding` appears by name only.

One skill from each group shows how the two differ. The `remote-api-integration` skill is for building integrations that call the Remote.com REST API, at developer.remote.com, which the skill's description associates with global HR, payroll and EOR (employer of record). Its stated uses include finding the right endpoint or scope, reading an endpoint's contract and calling REST endpoints.

By contrast, `remote-payroll-and-payslips` is about looking at pay information held in Remote. Both employees and employers can use it to view payslips, salary history and payroll breakdowns. Its description ties it to what a user mentions, such as payslips, pay stubs, paychecks, salary, net pay, deductions or a payroll period.